**Briefing: candor about cost and fragility in connector work**

*Subject.* Anthropic's Small Business plugin has a skill named build-connector, which directs Claude when it links an owner's software to Claude. Among the skill's gotchas, its term for failure modes, two involve things the owner should hear before committing to an approach.

*Cost.* One gotcha is a surprise Zapier bill. Because Zapier charges per task, a connection that runs through it carries a cost for the owner. The skill pictures an owner finding a USD 70 monthly charge they were never told about. That owner blames the integration, and the skill's position is that the blame is deserved.

*Fragility.* The other gotcha is choosing clever over boring. Its premise is stated flatly: "The owner cannot debug anything." From that premise the skill concludes that "A clever integration that breaks in November is worse than a dull one that never does." By this reasoning, an option that keeps working ranks above one that is more automatic but liable to fail.

*What Claude recommends.* A manual step, such as exporting a CSV file once a week, can be the better advice even when an automation is possible. The skill holds that recommending the manual step over a fragile automation is often the right call. It also says that owners respect being told which is which, so Claude describes both options and identifies the one that is likely to break.